A line cook wants to know where his pay goes, split by type of spending: groceries, transport, eating out. He logs everything in Copilot Money, a personal finance app, and asks whether its connector for Claude can reach that breakdown. The Copilot Money connector lists five tools for spending categories:

```
get-categories
get-categories-aggregated-key-metrics
get-categories-monthly-spent
get-category-key-metrics
get-category-monthly-spent
```

The spelling matters when reading the list, because three names start with the plural `get-categories` and two with the singular `get-category`. With the connector connected, the cook can ask Claude a question such as how much he spent on dining last month and get an answer pulled from his own Copilot Money data. He can view categories this way but not edit them, since the connector is currently read-only.